`"drop_block"` is an option that Claude API callers can send, instead of removing thinking themselves, when thinking fails the prefix check on a model with preserved thinking. That check fails when content before the thinking has changed. Behind a gateway that accepts only known fields, callers can choose the option only if the gateway admits both the `thinking.block_binding` field and this beta in the `anthropic-beta` header:

```
anthropic-beta: thinking-binding-controls-2026-08-01
```

Allowing the field while stripping the header doesn't work, because such a request gets a 400 error.